Meetings in a sales rep's week do not all receive the same amount of preparation when Claude writes a weekly prep brief with the Common Room plugin. The type of account decides whether research for a given meeting is Full, Standard or Minimal in depth. This calibration by account type is laid out in the briefing guide of the weekly-prep-brief skill, one of ten skills in the partner-built Common Room plugin, which is kept in Anthropic's knowledge-work-plugins repository.